**The `image` content block: formats and the `url` source**

The `image` content block carries a picture to the Claude Messages API. Supported formats are JPEG, PNG, GIF, and WebP. This Python block uses a `base64` source, with `image1_data` holding the encoded image:

```python
{
    "type": "image",
    "source": {
        "type": "base64",
        "media_type": "image/png",
        "data": image1_data,
    },
}
```

Using the `url` source type instead of `base64` lets Claude read an image hosted online. Amazon Bedrock and Claude Models on Google Cloud (Google managed) accept only base64 sources, and an organization admin can turn URL images off.